Community Funding NZ, the Claude marketplace plugin by All Too Human for searching New Zealand community grant funders, provides eight tools that an AI can call. Their names are `flag_funder_detail`, `get_funder`, `list_filters`, `report_outcome`, `rounds_closing_soon`, `rounds_opening_soon`, `search_funders` and `suggest_funder`. A user can ask in plain English and let the AI call the ones it needs.